**Sandboxed shell proxy behavior by platform**

The sandboxed shell in Claude Desktop on 3P is the isolated environment where commands such as `curl`, `pip` and `npm` execute during a task. On macOS and Windows it follows the OS proxy settings, including a PAC (proxy auto-configuration) script, which the sandbox evaluates per request itself. On Windows, only the user's own proxy settings are followed. On Linux, no proxy settings reach the sandboxed shell, and its commands connect directly.